A university's operations developer maintains one small HTTP client for everything Claude. The branch that sends chat requests adds a version header. The branch that pulls adoption numbers and adjusts spend limits for the Claude Enterprise organization was copied from older examples and leaves it out.

Both branches should send it. On September 1, 2026, the guides for these APIs began showing the `anthropic-version` header:

- the Claude Enterprise endpoints of the Admin API (user management and spend limits)
- the Claude Enterprise Analytics API
- the Compliance API

The header belongs on every request to those endpoints, as in the rest of the Claude API. The developer can move `anthropic-version` into the client's shared default headers so that analytics and spend-limit calls carry it along with the chat requests.